For a spreadsheet-analysis product, a developer wants pandas installed before the agent starts work. To keep access narrow, he listed `pypi.org` and `files.pythonhosted.org` as the permitted hosts. The create request still comes back with a 400 error.

In Claude Managed Agents (beta), a cloud environment's `packages` field preinstalls software into the sandbox. When the environment uses `limited` networking and specifies `packages`, `allow_package_managers` must be `true`. The setting defaults to `false`, and the API rejects the request otherwise, even when `allowed_hosts` names the registry hosts. The working Python SDK call is:

```python
environment = client.beta.environments.create(
    name="data-analysis",
    config={
        "type": "cloud",
        "packages": {"pip": ["pandas"]},
        "networking": {"type": "limited", "allow_package_managers": True},
    },
)
```

That flag already opens both Python hosts he had listed.